**Q: Policy A sets one part of our OpenTelemetry config and policy B, ranked lower, sets a different part. Will a user in both groups get the two merged?**

No. In the Enterprise Admin Console for Claude Desktop 3P, five kinds of settings are each resolved as a whole: OpenTelemetry settings, the token limit, the banner, Auto mode rules, and Claude.ai data import settings. For each one, only the user's highest-ranked permission policy that sets any part of it applies. In your case that is policy A. The parts that policy A leaves unset keep the organization-wide value, and they are not filled in from policy B. If these users need B's value, set it in policy A as well.